Queries that are served inside AWS, without being passed to a third-party search engine, are a stated property of one of the web search plugins a Claude user can add. Each search travels through an AgentCore Gateway, and that gateway sits in the user's own AWS account. This is how the Claude marketplace listing for AWS Web Search describes the route that the plugin's searches take.